`GET /v1/models` and `GET /v1/models/{model_id}` are the Models routes of Claude Models on Google Cloud (Anthropic managed). The first lists models and needs the Google Cloud IAM permission `models.list`. The second looks up a single model and needs `models.get`. Both permissions are read-only, and all three predefined roles include them: `roles/claude.admin`, `roles/claude.user` and the narrowest one, `roles/claude.viewer`.